**Why a pooled average can disagree with the report**

Take two cases: one has three status-ok reps scoring 1, 1 and 0, the other a single status-ok rep scoring 1. Pooling the four reps gives 0.75. Averaging within each case first (about 0.67 and 1) and then across cases gives about 0.83. A hand-built hillclimb results page in the `claude-api` skill's workflow uses the second calculation, because that is how the report builder takes means for `report.html`.